**Q: R&D in the initiating-coverage model: one line or several?**

Several. The research and development (R&D) expense template in Task 2 of the initiating-coverage skill, from the equity-research plugin in Anthropic's financial-services repository, has six rows. It starts with R&D headcount and compensation per head, continues with R&D personnel costs and R&D other costs, and finishes with total R&D and that total as a % of revenue. Each row runs across the years 2021A to 2029E, where "A" marks historical years and "E" marks projected ones. The template is part of Step 3, Model Operating Expenses, and uses these labels:

```
R&D Headcount
R&D Comp per head
R&D Personnel Costs
R&D Other Costs
Total R&D
% of Revenue
```